A white-label quiz builder charges each school for its Claude usage and estimates the amount by adding up everything in the outgoing request. Some estimates for Claude Haiku 5.5 chats may include earlier reasoning that the model never received.

Send the beta header `thinking-binding-controls-2026-08-01` and read `input_transformations` in the Messages API response. An entry of type `thinking_dropped` means that the replayed `thinking` block was removed, and removed blocks are not billed. The reason makes no difference to that:

- `prefix_binding_mismatch`: the history already sent was changed.
- `model_binding_mismatch`: the conversation moved to a model that cannot read the block.
- `organization_binding_mismatch`: another account sent the block.

Leave those blocks out of the estimate. Filter on `type`, though, because the array's other entry type, `thinking_mismatch_allowed`, marks a block that reached the model and was billed.